After a long labeling project, an analyst at a crypto payments firm has a spreadsheet of 800 named addresses and expects the upload to be instant.

For very large contact files of more than 500 rows, the tres-import-contacts skill in the TRES Finance plugin for Claude Code tells Claude to warn the user that the import will take a while and to ask for confirmation. His 800 rows cross that threshold, so he sees the warning and is asked whether to go ahead.

The way contacts are sent explains the wait. According to the skill, the TRES API has no bulk endpoint, so every row takes one call for the name and another if it has tags, and larger imports are processed in batches of 10 parallel calls. Progress appears every 25 contacts once the import is running.